The `.claude/skills` folder of a repository became a place from which cloud sessions load plugins and mods in Claude Code 2.1.335. The support comes with a warning about hooks. A hook that reaches out of its plugin's folder with `../` fails in a cloud session, and that failure can block shell commands.